A computer-vision researcher needs frames from one particular person in a Zoom meeting, fed into her own C++ code. For the Zoom Meeting SDK for Windows, the zoom-meeting-sdk-windows skill gives three steps. First she starts raw recording with `StartRawRecording()` once `CanStartRawRecording()` returns `SDKERR_SUCCESS`. Second she creates a renderer, handing it a delegate, the object whose methods will receive the frames. Third she sets the resolution and subscribes to the participant's `uint32_t` user ID.

```cpp
IZoomSDKRenderer* videoHelper = nullptr;
ZoomSDKRendererDelegate* videoSource = new ZoomSDKRendererDelegate();

// after raw recording has started:
SDKError err = createRenderer(&videoHelper, videoSource);
if (err != SDKERR_SUCCESS || !videoHelper) {
    return false;
}

videoHelper->setRawDataResolution(ZoomSDKResolution_720P);
err = videoHelper->subscribe(userId, RAW_DATA_TYPE_VIDEO);
if (err != SDKERR_SUCCESS) {
    return false;
}
```

Each step includes a check for `SDKERR_SUCCESS`. Frames then arrive in the delegate's `onRawDataFrameReceived()`.